A product manager for a train-timetable puzzle game writes a ticket: give Claude an exact allowance of tokens for reasoning on every level, so that the number can sit in a spreadsheet. The engineer who picks it up wonders whether this is still the way to build on Claude Platform.

A fixed token budget for thinking is called extended thinking. It is deprecated and belongs to earlier models, which makes it a poor base for a new game.

With adaptive thinking, Claude decides how much reasoning each request needs: little or none for a one-fact question, and much more for a tricky problem. On the Messages API with Claude Opus 5.6, the engineer passes this in Python:

```python
thinking={"type": "adaptive"}
```

Effort then tunes how readily and how deeply Claude thinks, higher for shallow answers and lower for costly routine ones.